**Do Claude Opus 5.6 and Claude Sonnet 5.6 accept the same earlier thinking, or is one pickier?**

Claude Sonnet 5.6 reads the narrower set. When a conversation replays `thinking` blocks, the API first runs a model check: does the current model read blocks from the model that produced them? Both 5.6 models pass that check for blocks from Claude Opus 5.5, Claude Sonnet 5.5, Claude Haiku 5.5, Claude Opus 5, and earlier Opus, Sonnet and Haiku models.

Claude Opus 5.6 reads three more sources: Claude Sonnet 5.6, Claude Fable 5.2 and Claude Mythos 5.2. A conversation started on Claude Fable 5.2 therefore keeps its reasoning on Claude Opus 5.6, and Claude Sonnet 5.6's list doesn't include that model. The behavior of the two 5.6 models has not yet been observed directly.